Up to 100 members can be singled out when reading effective spend limits with the Anthropic Terraform provider. Each is named by a tagged user ID beginning with `user_`, and the IDs go into the optional `user_ids` argument of the `anthropic_effective_spend_limits` data source. A configuration that builds this list dynamically should account for the empty case, because a list with no entries matches no members at all.

```hcl
data "anthropic_effective_spend_limits" "members" {
  user_ids = ["user_...", "user_..."] # at most 100 entries
}
```